An organization that wants its Claude Code sessions to execute on compute it operates, rather than on infrastructure Anthropic hosts, gained an option in public beta on August 6, 2026. On that date Anthropic announced the capability under the name self-hosted environments, which move the running of a session onto the organization's own infrastructure.